**Decision guide: choosing an Engagements endpoint in the Zoom Contact Center API**

The Engagements tag of the Zoom Contact Center API contains 8 operations, according to the Contact Center reference shipped with the partner-built Zoom plugin in anthropics/knowledge-work-plugins. The goal of the request determines which one applies.

- **To start an engagement,** send POST to `/contact_center/engagement`, which has no trailing "s". The operation ID is `Startworkitemengagement`.
- **To see a list of engagements,** send GET to the plural `/contact_center/engagements` (`listEngagements`).
- **To read one engagement,** call `getEngagement` with GET on `/contact_center/engagements/{engagementId}`.
- **To change one engagement,** call `updateEngagement` with PATCH on that same path.
- **To fetch attachments,** append `/attachments` to the engagement's path and use GET (`ListAttachments`).
- **To fetch events,** append `/events` instead (`getEngagementEvents`).
- **To fetch the survey,** append `/survey` (`getEngagementSurvey`).
- **To poll a recording's status,** use GET on `/contact_center/engagements/{engagementId}/recordings/status` (`EngagementRecordingStatus`).

Those eight entries amount to one POST, one PATCH and six GET requests. Deletion is absent, because the tag includes no DELETE operation.

One nearby task falls outside this tag. Controlling a recording, as opposed to checking its status, is done with PUT on `/contact_center/engagements/{engagementId}/recording/{command}`. That endpoint spells the segment as singular `recording` and is grouped under the Call Control tag, while the status endpoint uses plural `recordings`.

Before any of these calls is implemented, the exact scopes should be confirmed on the Zoom API Hub page for that operation.